A backend developer whose service has been blamed for an outage wants more than a verdict. She wants to know when things happened, what shows her service was at fault, and whether anyone considered other explanations. The `postmortem-report` skill in Anthropic's "Ship Your First Managed Agent" workshop sample, which directs an agent writing a postmortem PDF, asks for exactly this material.

For each root cause, the report must give four things: a timeline in UTC, the evidence that proves the cause, what was ruled out, and the fix. The requirement applies per root cause, so a night with two separate causes gets two such sets. It matches the skill's stated goal that an engineer can check every claim, and it would give the developer specific evidence and rejected alternatives to examine.